**Am I right that the Stytch plugin splits SDK settings into different tools for Consumer and B2B?**

Yes. The Stytch MCP Server, which the Stytch plugin in the Claude marketplace provides for AI assistants to manage a Stytch Project programmatically, has a separate pair of SDK configuration tools for each. On the Consumer side, `getConsumerSDKConfig` reads the configuration and `updateConsumerSDKConfig` changes it. For B2B, the matching tools are `getB2BSDKConfig` and `updateB2BSDKConfig`. That makes four SDK configuration tools in total, two that get and two that update. The names follow one pattern: the verb, then `Consumer` or `B2B`, then `SDKConfig`.